An in-house team using the employment-legal plugin from Anthropic's claude-for-legal repository works purely from practice-level context, with no separate folder per client. That is the default state. Separation by matter begins only when a private-practice user goes through the cold-start interview (the plugin's first-run setup), or when someone edits the practice-level CLAUDE.md under its `## Matter workspaces` heading. The feature that either route switches on is called matter workspaces.